**Setting `BUN_INSPECT` does nothing with Claude Code anymore. Why?**

The binaries are built differently now. Claude Code 2.1.339 (December 7, 2026) changed the binaries for every platform to be compiled ahead of time, and these builds ignore `BUN_INSPECT`. They also ignore most flags passed through `BUN_OPTIONS`, so check any script that depends on that variable too.

One more requirement arrived with the same change, for Linux and macOS only: the binaries need a stack limit of at least 540 KB. If you run Claude Code somewhere with a tightly restricted stack size on either system, confirm that the limit meets that minimum before using 2.1.339 or later.